**Creating, fetching and changing an organization plugin (Anthropic TypeScript SDK, beta)**

A new plugin for an organization starts with a POST to /v1/organizations/plugins. An existing plugin lives at /v1/organizations/plugins/{plugin_id}, where GET reads it and POST changes it. Whichever of these three operations runs, the Anthropic TypeScript SDK hands back the same type, `BetaPlugin`. The matching beta methods, in that order, are `create`, `retrieve` and `update` on `client.beta.organization.plugins`; the last two take the plugin ID before the params object.

```ts
const created = await client.beta.organization.plugins.create({ ...params });
const fetched = await client.beta.organization.plugins.retrieve(pluginID, { ...params });
const changed = await client.beta.organization.plugins.update(pluginID, { ...params });
```